**A setting my company pushed to Claude Code won't change. I tried my own `settings.json`, then `settings.local.json`, then `--settings`. I thought the command-line flag beat everything?**

The flag doesn't outrank managed settings. Claude Code supports a file called `managed-settings.json` that holds enterprise-enforced settings, and neither your own settings files nor values passed with `--settings` can override it, apart from narrow exceptions.

It is a system-level file, separate from the project's `.claude/` directory and your `~/.claude` directory, and its exact location varies by operating system. If the value comes from managed settings, editing your user, project, or local settings files generally won't change it.